**Can the token URL be public instead of on the tunnel?**

*I've set up plenty of OAuth integrations, and I expected to paste any reachable token URL into Tunnel OAuth configuration for our Claude Enterprise MCP tunnel connector. Is a tunnel hostname mandatory?*

It isn't mandatory, but the choice is narrow. The **Token endpoint** and **Registration endpoint (optional)** fields of that connector setting also take a public `https://` URL, provided that Claude can reach it and that it shares its origin with the **Authorization endpoint** value. Sharing an origin means that the scheme, host and port all match.

So only two locations are accepted: that origin, or a hostname under `tunnel.anthropic.com`. The restriction exists because these URLs are where Claude sends the token exchange and the client credentials.